Exported variables such as `ANTHROPIC_GOOGLE_CLOUD_PROJECT` and `ANTHROPIC_GOOGLE_CLOUD_WORKSPACE_ID` configure the SDK client for Claude Models on Google Cloud (Anthropic managed), and Java has a specific call for reading them. That call covers the project, location, workspace ID, and base URL variables, and it also reads Application Default Credentials. A Java developer who has signed in with `gcloud auth application-default login` and set those variables uses:

```java
GoogleCloudBackend.fromEnv()
```